A startup's engineering lead is two days from shipping a desktop app and wants to know which library problems are serious enough to halt the release. The `/oss-review` skill in Anthropic's claude-for-legal ip-legal plugin sorts open source license findings into four levels, and it reserves the top one, 🔴 Critical, for three cases.

The first is strong copyleft (licenses such as GPL and AGPL that require broad source disclosure) in a deployment that triggers it, for example GPL in a distributed binary or AGPL in a SaaS product. The second is a non-OSI, source-available license that the business model actually conflicts with, such as SSPL while building a managed service. The third is a license that cannot be determined on a load-bearing package. Since her app is a distributed binary, a GPL library compiled into it would land in this tier, and strong copyleft goes to an attorney before shipping.